A chess club platform has a dozen functions about ratings: blitz, rapid, junior, historical and more. Its assistant on `claude-opus-5-5` finds functions on demand, and the logs show five matches for a ratings lookup. The developer suspects that the other seven were lost from the catalog.

Five is the default ceiling. One search with Claude Platform's tool search tool returns up to 5 matching tools as `tool_reference` blocks, which the API expands into full definitions. A list of five therefore doesn't show that only five tools are relevant.

The default can be overridden: Claude can set a `limit` in its search input, so the value comes from Claude when it runs the search. The developer's part is to send all twelve definitions in the `tools` array, using `defer_loading: true` for those that should load only when discovered.